**Standard of proof in `preserved-thinking-migration`**

`preserved-thinking-migration`, a `/claude-api` workflow, relies on the Claude API's own response as its evidence. It identifies the edits a particular harness makes to content already sent, uses the response to show that an edit breaks thinking, and uses the response again to show that the fix holds. Edits are repaired one at a time. The workflow serves models with preserved thinking, such as Claude Mythos 5.2 and Sonnet 5.5+, where such edits invalidate later `thinking` blocks.